**I've been in the same Claude Code chat all afternoon and it's getting huge. Can I see what's taking up the room and trim it? I also have a random side question that I'd rather not pile onto the thread.**

Three commands cover this. Run `/context` to see what is filling the context window. When you want space back, `/compact` summarizes the conversation, which frees room in the window. For the side question, use `/btw` followed by what you want to ask: a question asked that way isn't added to the conversation history, so it doesn't lengthen an already long Claude Code session.